# Worked example: a Claude for M365 tool call interrupted in Excel

A user on Windows asks Claude for M365 to restructure a worksheet. This timeline follows the add-in's short-lived local data.

**10:00.** A tool call begins, and it has a record in the `claude-office-inflight` store.

**10:01.** Claude asks the user to approve an action. The record is deleted while Claude waits, then written again afterwards. The same happens when Claude waits for an answer to a question.

**10:03.** Excel closes mid-call. Normally the record would be deleted when the call ended, or when the user stopped Claude, started a new chat, or opened a saved conversation. None of these happened, so it stays.

**10:20.** The user opens a Claude for M365 add-in that uses the same store. More than 10 minutes have passed since the call began, so the leftover record is deleted. Had the user opened it at 10:05, that condition would not yet have been met.

At that same opening, the current version also deletes any crash-detection data it finds. Versions of December 3 to 7, 2026 kept one `claude-office-inflight` record per open pane and left one local storage marker per closed pane. Neither held document, conversation, or account details, and current versions keep neither.

**10:21.** The user starts a new chat. Any content an earlier add-in version left in `claude-office-snipped-results` is deleted. Deleting all chats or opening a saved conversation also clears it, as does the first time in a new chat that Claude moves content out of its working context or asks for moved content back. Saved conversations lose nothing, because each holds its own copy of that content.